An unfilled image slot in a Canva template can render a stock picture, so a post appears complete when it is not. Claude guards against this in the sample July run for Okonkwo Mechanical, where a two-image before-and-after template meets a single photo. Before generating, it offers the owner two options: supply the missing photo, or use a single-image template for that post. The worked example of the social-content-engine skill in Anthropic's small-business plugin names this check the slot inventory.